**Which usage limits come with Claude Pro, Max, and Ultra?**

*I thought every Claude subscription just had a five-hour cap and nothing else. Is that still how it works for someone comparing plans for Claude Code?*

That picture is incomplete. The limits differ by plan:

- **Pro:** a five-hour session limit and a weekly limit.
- **Max:** a five-hour session limit, a weekly limit, and a separate weekly limit for Fable.
- **Ultra:** a weekly limit and a separate weekly limit for Fable. Verified Ultra accounts have no five-hour session limit.

So all three plans have a weekly limit, and the exemption from the five-hour limit depends on the Ultra account being verified. These limits apply to Claude and Claude Code together.